An administrator at a university lab, Helen, inherited scripts that manage tunnels through `/v1/organizations/tunnels`. A colleague's newer code uses a shorter path, and she is unsure which one new work should target and whether her scripts are about to break.

The shorter path belongs to the Claude API's Tunnels API, whose endpoints sit under `/v1/tunnels`. It supersedes the Admin API endpoints at `/v1/organizations/tunnels`. The older endpoints remain available during a migration window, so Helen's scripts have time to move.

For new work she uses the Tunnels API: replacing a tunnel's connector token, for example, is `POST /v1/tunnels/{tunnel_id}/rotate_token`. The Tunnels API is in research preview, so each request needs the `anthropic-beta: mcp-tunnels-2026-06-22` header, and the API may change without a deprecation period.